**Q: Writing an error handler for Claude API Workspace updates. Where's the machine-readable reason, and what values should I expect?**

Read `error.details.error_code` in the response body of Update Workspace (`POST /v1/organizations/workspaces/{workspace_id}`). The codes, grouped by HTTP status, are:

- **400:** `access_transparency_required`, `baa_confirmation_required`, `external_key_validation_failed`, `external_key_validation_timed_out`, `key_profile_mismatch`, `storage_profile_mismatch`, `user_profile_cleared`, `user_profile_not_found`, `workspace_policy_violation`
- **403:** `sandbox_egress_restricted`
- **409:** `external_key_changed`
- **503:** `change_outcome_unknown`

Most of them share status 400, so branching on the status alone won't tell them apart. The endpoint can also return the Claude API's general HTTP errors, and your handler should cover those as well.